**403 "Missing scope" error from Teams tools in Claude**

A 403 "Missing scope" error comes from Teams tools in Claude's Microsoft 365 connector when the tenant consented before Team.ReadBasic.All joined the permission set. Claude needs that permission to list the teams a user belongs to. A Microsoft Entra Global Administrator fixes it by repeating manual admin consent in Microsoft Entra ID. Connecting again through Claude doesn't help, since the consent screen isn't shown once the tenant has approved the connector. Repeated consent grants the full current set, write permissions included, so deliberately revoked write permissions must be revoked again afterward.